**Keeping a hand on every edit**

Some developers want a say after each change to their Claude app during eval iteration. "Until plateau" is the wrong pick for them, since that mode continues autonomously until gains flatten or a protected metric regresses. The fitting choice in `/claude-api hillclimb` is "one round at a time", where every proposal, run and report is followed by a fresh question. A developer content to review after a batch, say four rounds, and then decide on more picks "N rounds" and supplies the number.